Token Weather, a context-window forecast mod in anthropics/claude-code-playground, was tested in Claude Code with Claude Haiku 4.5 on a test repo of five 42 KB source files. Over three turns, each reading more files, the band above the prompt moved from ☀ 18% to ☂ 67% to ☇ 81%. At the point where the band read 81%, Claude Code's own notice read 90%. The notice is higher because it counts toward the auto-compact point, while the mod's percentage is of the full window.